Before executing setup, an interactive Claude Code slash command can give its user three ways forward: Yes proceeds with setup, No starts over, and Modify adjusts specific settings. The command first displays every selection in a summary, then asks "Does this configuration look correct?" under the header "Confirm" through the AskUserQuestion tool. One more instruction handles the third answer:

```markdown
If "Modify", ask which specific setting to change.
```

This is the confirmation stage of the multi-stage workflow template in Anthropic's plugin-dev command-development skill.